**Estimating the cost of cached tokens: the 0.05x rate**

A cost estimate for prompt caching on the Claude API has to use each model's own cache read price, since that price is not the same for every model. One model had its rate halved on October 7, 2026: Claude Sonnet 5.5. Reading a million cached tokens on it was $0.20 USD (0.1x base input) and is now $0.10 USD (0.05x base input). Only the cache read line of an older estimate needs updating, because cache writes and every other price stayed where they were.